Warehouse staff at Ingrid's company see "wms-inv-sync" in their assistant's list of connected Model Context Protocol (MCP) servers, and nobody knows what it is. Her first idea is to rename the identifier to something friendlier.

MCP 2026-07-28 separates the two jobs in the `Implementation` interface, which describes an MCP implementation. The required `name` is intended for programmatic or logical use. It served as a display name in past specs and still does as a fallback when `title` is absent, as in Ingrid's server. The optional `title` is meant for UI and end-user contexts, and it should be easy to read even for people unfamiliar with domain-specific terminology. Ingrid leaves the identifier alone and adds a label:

```json
{
  "name": "wms-inv-sync",
  "title": "Warehouse Stock Levels",
  "version": "1.0.0"
}
```